**Inventory worksheet: what stays behind when you leave an existing Anthropic organization**

Use this worksheet when moving workloads to Claude Models on Google Cloud (Anthropic managed), the offering in which Anthropic runs the Claude API and Google Cloud handles access and billing. Conversion isn't available for any existing Anthropic organization, including one used with the Claude API directly. The destination is always a new organization, and creating it through account setup comes before everything else.

List what you have under each row, then apply the action.

| Item in the existing organization | What happens | Action |
|---|---|---|
| API keys | Don't carry over | Grant IAM roles on the Google Cloud project instead of creating keys |
| Workspaces | Don't carry over | Recreate them |
| Claude Console settings | Don't carry over | Configure them again |
| Files, skills, batches | Stay in the existing organization | Plan for them |
| Claude Managed Agents resources | Stay in the existing organization | Plan for them |
| Zero data retention (ZDR) arrangement, if any | Doesn't carry over | Request ZDR from your Anthropic account representative |

The last row has an exception. A new ZDR arrangement might not reach every model: Covered Models, Claude Opus 5.6 among them, require 30-day data retention unless the organization qualifies to use them under ZDR.

The schedule is yours to set. Because the old and new organizations are independent, both can serve traffic at once, and workloads can move gradually. Billing for the existing organization continues as it is. Confirm that the new offering supports the features your code uses, and check its rate limits before production traffic shifts.